Rewording a prompt by hand gives no evidence of which version is faster without hurting the answers. For a Claude API project that has settled on a model and an effort level, candidate wordings can instead be tried against the project's own eval. The subcommand that does this is `/claude-api hillclimb`, with its goal set to "Cut latency". It depends on an eval that can actually be run, so a project lacking one has to deal with that gap first.